**Matching a meeting task to its stream format**

Real-time captions for a Zoom meeting are built from JSON transcript data. Visual AI or recording works from H.264 video, while transcription or analysis works from PCM 16-bit audio. These three pairings of task and format come from the media types table in the Zoom plugin's use-case page, published in Anthropic's knowledge-work-plugins repository. The service that supplies all three streams is Zoom RTMS, or Realtime Media Streams.